**The `grant-rfp-writer` skill**

`grant-rfp-writer` is part of the Claude Small Business plugin, available on Pro, Max, Ultra, Team and Enterprise plans. The skill finds grants and bids that a business qualifies for, says which are worth pursuing, and drafts the application. By default it uses Docusign, Google Calendar, Google Drive or Microsoft 365, and Trello.